**Q: Customer replied "can you do better at 1,000?" New quote, right?**

A: No. Under the `quote-build` skill in Anthropic's Claude for Manufacturing plugin, that reply is a counter, meaning a customer coming back on a quote already issued, and a counter is not a new quote. The skill tells Claude to revise the existing quote in place and preserve a change record, which is the log kept for each revision. The same handling applies to the other examples the skill gives: "we need it two weeks earlier" and "drop the anodize". Whether the customer wants a better price at a higher quantity, an earlier delivery or a finish removed, the quote they already hold is the one that gets revised.